**What skills would I actually come away with from AI Fluency for Scientists?**

The Claude Academy course AI Fluency for Scientists (beta) lists three abilities you should have by the end. First, you learn to get help analyzing sensitive data without handing over the data itself. Second, you learn to request answers you can verify, where the code, the assumptions and the sources are laid out for you to inspect. Third, you learn to delegate an entire workflow and then test whether the output deserves your trust. The course is aimed at life scientists and teaches mostly through exercises done in Claude.